An evaluation task can look hard only because its wording is obscure. When the problem underneath is easy after the phrasing is decoded, a model's score reflects its ability to decipher prompts and not the skill the eval was meant to test. The remedy is a plainly stated rewrite, which Claude is told to suggest whenever difficulty lives mostly in the phrasing. Anthropic's "Picking the Right Model" workshop, in the cwc-workshops repository, gives this advice in the eval-audit-and-sweep skill's Phase 1 audit checklist, `references/audit.md`, under the heading "Difficulty comes from the problem, not the prompt."